**`target` on `anthropic_federation_rule`**

`target` is a required argument of `anthropic_federation_rule`, the resource in the public beta Anthropic Terraform provider that binds an external OIDC identity to Anthropic. It names the identity that tokens minted via the rule act as. Currently it is always a `service_account` target, which carries the tagged ID of the service account in `service_account_id`. The ID below is a placeholder.

```terraform
target = {
  service_account = { service_account_id = "svac_01SDCCSbTxrXDpWc1phhtcfK" }
}
```